Tomasz, an associate at a wealth management firm, is preparing for a review meeting in a Claude conversation. Halfway through, he needs a client's record, wants to see which follow-ups are open, and has a remark to save before he forgets it.

The Nevis MCP connector covers all three needs. It links Claude to Nevis, which calls itself "The AI platform for wealth management." According to its Claude marketplace listing, once the connector is connected, a user can ask Claude to look up clients, review and update tasks, and capture notes without leaving the conversation.

Tomasz can therefore ask Claude in plain words to find the client, show his tasks, update one of them, and record his remark as a note. One condition applies: the connector requires an active Nevis account, so a colleague without one could not use it.